**Leave types in log-leave**

The log-leave skill, part of the employment-legal plugin in Anthropic's claude-for-legal repository, adds an employee's leave to a register so that deadlines can be tracked. Its intake prompt includes one question about the kind of leave, and that question offers four types: FMLA, state leave, USERRA and ADA accommodation. For state leave, the user is also asked to name which state's leave it is.